Two cities and two kinds of information make several lookups that do not depend on each other, which suits a test of parallel tool use (multiple tool calls in one Claude API response). A request to `claude-opus-5-6` can ask, "What's the weather in SF and NYC, and what time is it there?" To answer it, the request supplies a weather tool with a required `location` string and a time tool with a required `timezone` string, for example America/New_York. Those tools are named `get_weather` and `get_time`.